How many properties does this unannotated class contribute to a schema for Claude structured outputs in Java?

```java
static class Station {
    public String name;
    private String line;
    private String note;

    public String getLine() { return line; }
}
```

It contributes two. `name` qualifies as a `public` field, and `"line"` is derived from the `public` getter `getLine()`. `note` is left out, since it is `private` and has no getter. This is the default rule of the Claude Java SDK: `public` fields and `public` getter methods define the schema properties.